**`client.join()` in Zoom Meeting SDK Web Component View**

`client.join()` enters a meeting in Component View, the embeddable, Promise-based option of the Zoom Meeting SDK for Web. Four fields are required: `signature`, `sdkKey`, `meetingNumber` (a string or a number) and `userName`. It also accepts `password`, `zak` for the host's ZAK token, `tk` for a registration token, and an optional `userEmail`. The password field is all lowercase here, whereas the full-page Client View spells it `passWord`.

```javascript
await client.join({
  signature: string,
  sdkKey: string,
  meetingNumber: string | number,
  userName: string,
  password: string,   // lowercase
  zak: string,
  tk: string,
  userEmail: string,
});
```